Claude Code, Anthropic's terminal-based coding assistant, comes with four kinds of capability for the development workflow:

- **File operations:** it searches, reads and edits files in the project.
- **Terminal access:** it runs commands directly from the conversation.
- **Web access:** it searches documentation, fetches code examples and more.
- **MCP server support:** connecting MCP (Model Context Protocol) servers adds further tools.